# On-call runbook: spend is climbing on a Managed Agents session with async tools

Use this for Claude Managed Agents sessions created with async tools. There the agent starts scripts that make tool calls, and those scripts can outlast the agent's own activity.

**Step 1: find out whether the agent stopped.** Look through `session.error` events, then check each `session.status_idle` event, including those with `requires_action`, for `stop_details.type` equal to `refusal`. Refusals and errors can leave scripts open. They accrue runtime while working, and possibly while the server has paused them for a lot of unread output. No idle doesn't mean no refusal: only an idle reports one, and it might never come.

**Step 2: ask for status.** Silence alone proves little, because text in a response that starts or waits for a script might produce no `agent.message`. A `user.message` requesting a report raises the chance of getting one.

**Step 3: if the work is unwanted,** send a `user.interrupt` to end the scripts.

**Step 4: if the session has hit its budget,** expect new calls not to run and the list cost possibly to exceed the cap, since open scripts and their open calls can continue and allowed calls still run. Decide whether to keep the scripts before touching any pending call:
- The server ends scripts that call again after their first budget error, and those it had paused for unread output.
- To keep them, raise or remove the budget before any open call on their thread gets a result. Answering a waiting call first is too late.
- If only MCP Tasks run on a thread, the server cancels them and ends their scripts.

**Step 5: if there is no budget,** you can't add one now. Set `budget` at creation for future sessions.